**Q: My SSH key has a passphrase. I expected `claude --teleport` to prompt for it the way git normally does, but the branch fetch just failed. What's going on?**

When teleport fetches a Claude Code cloud session's branch, the fetch never waits for input in your terminal. If git or ssh would ask for a password, a key passphrase, or confirmation of a new SSH host, the fetch fails instead of prompting. The checkout then works only if your local clone already has the branch.

For the two SSH cases (the passphrase and the new host), prepare before teleporting: load your key into `ssh-agent`, then fetch once by hand to record the host.

```bash
git fetch
claude --teleport
```